An operations manager's notes to the CEO keep running to two pages, and she wants a fixed, short shape. The stakeholder-update skill in Anthropic's Product Management plugin supplies an executive template:

```
Status: [Green / Yellow / Red]

TL;DR: [One sentence — the most important thing to know]

Progress:
- [Outcome achieved, tied to goal/OKR]
- [Milestone reached, with impact]
- [Key metric movement]

Risks:
- [Risk]: [Mitigation plan]. [Ask if needed].

Decisions needed:
- [Decision]: [Options with recommendation]. Need by [date].

Next milestones:
- [Milestone] — [Date]
```

Green means on track, Yellow at risk and Red off track. Each risk carries a mitigation plan, and each needed decision carries options, a recommendation and a need-by date. The skill gives two length limits: its workflow step says to keep the update under 300 words, while its executive tips say under 200 words, adding "If they want more, they will ask." A draft under 200 words satisfies both.